**Q: If my model never calls Claude's advisor tool, I pay nothing for it, correct? I figured billing starts at the first consultation.**

No. The advisor tool (beta) lets the model running your task, the executor, escalate to a stronger model, and its definition is about 1,000 prompt tokens per request. That adds cost even when no consultation happens.

Anthropic measured this on GPQA Diamond with a Claude Opus 5.5 advisor that was consulted on none of the 198 questions. Cost per question rose 12% with Claude Haiku 5.5 as executor, at its default `medium` effort, and 25% with Claude Sonnet 5.5, at its default `high` effort. Scores stayed within run-to-run noise of each executor alone.